**I assumed the AI School by MakeBox plugin was just a pile of lessons with nobody behind it. Is that right?**

No, the listing describes more than lessons. Alongside its learning path and practical lessons, the AI School by MakeBox plugin in the Claude marketplace offers three further things: project scaffolding, reviewed answers, and requests to a human teacher. The scaffolding side matches the `project-starter` component, which helps a learner set up their own AI project with a Markdown structure. The teacher side matches `mentor-requests`, which handles a learner's questions to the school's teacher. A person is therefore part of the offering, and a learner can send that person a question through the plugin.